**Q: I've been running huge Claude Code sessions, and a colleague said message threads cut the wait by roughly a third on really long requests. Is that accurate?**

Your colleague has it about right, within limits. According to Anthropic's changelog entry of November 2, 2026, Claude Code requests with 500K to 1M tokens see median time to first token drop by about 35% with message threads. Time to first token is how long you wait before output starts arriving. The figure is a median, it was reported for Claude Code, and it covers that 500K to 1M token range. Message threads are the beta feature that sends only new messages and the previous response's ID after the first request.